Omar runs a tutoring app on a tight budget. His agent decides for itself when to ask a pricier model for help, and he worries that it could ask too often, or that he couldn't tell what the help had cost.

The advisor tool, introduced in beta on the Claude Platform on April 9, 2026, has built-in controls for both worries. The tool lets the executor model, which runs the task, consult an advisor model. The `max_uses` parameter caps advisor calls per request:

```python
{
    "type": "advisor_20260301",
    "name": "advisor",
    "model": "claude-opus-4-6",
    "max_uses": 3,
}
```

With this entry in `tools`, the executor can consult Opus 4.6 at most three times in a request. For tracking, advisor tokens are reported separately in the usage block, so Omar can follow spend per tier, advisor apart from executor.